To teach Claude Code's auto permission mode about the environment you work in, you can run a guided setup that learns from two inputs: the project itself and your recent sessions. Claude Code 2.1.304, released on October 19, 2026, added this setup and extended it to telemetry-disabled sessions as well as sessions on the Claude apps gateway, Foundry, Vertex and Bedrock. The command that starts it is `/auto-mode-setup`.